Devon's project has a file named `local-config` that is really a symlink, a file entry that points to another file. He references it in Claude Code with an `@` mention, which means typing `@` followed by a file's path in the prompt. In place of the contents, he gets `not read: symlink to a likely secret`.

The file that the symlink points to wasn't read, because it looks like a secret. What happens next is Devon's choice. If he wants Claude to read it, he adds a `Read` allow rule, a permission rule that lets Claude read a given file. The rule is for the file that the symlink points to. After adding it, he mentions the symlink again with `@local-config`. If he doesn't want Claude to see that file, he adds no rule.